**Exercise with solution: define a reader and its supervisor**

*Task.* Using the Python SDK and Claude Managed Agents (beta), prepare two agents for surveying open-source charting libraries. A worker should search and read at low cost without changing anything. A lead should plan, check the worker's citations and write the final comparison. Answer these questions:

1. Which model does each agent use, and which is created first?
2. Which tools does the worker get?
3. What does the lead's toolset enable, and why?

*Solution 1.* The worker runs on `claude-haiku-5-5` and the lead on `claude-opus-5-6`. The worker is created first, because the lead's roster (its list of delegates) refers to `worker.id`.

*Solution 2.* Setting `"enabled": False` in `default_config` turns tools off by default, and `configs` switches five back on.

```python
worker = client.beta.agents.create(
    name="Web researcher",
    description="Fast, low-cost, read-only researcher. Give it one well-scoped question; it searches, reads, and reports findings with sources.",
    model="claude-haiku-5-5",
    system="Answer exactly the question you are given. Search and read as much as you need, then report concise findings with a source URL or file path for every claim.",
    tools=[{
        "type": "agent_toolset_20260401",
        "default_config": {"enabled": False, "permission_policy": {"type": "auto"}},
        "configs": [{"name": n, "enabled": True} for n in ("read", "glob", "grep", "web_fetch", "web_search")],
    }],
)
```

The `system` prompt confines the worker to the question it receives and requires a URL or file path for each claim.

*Solution 3.* The lead enables `web_fetch` and `web_search` explicitly, because it verifies sources itself:

```python
lead_tools = [{"type": "agent_toolset_20260401",
               "default_config": {"permission_policy": {"type": "auto"}},
               "configs": [{"name": n, "enabled": True} for n in ("web_fetch", "web_search")]}]
```

Pass this list as `tools` in the second `client.beta.agents.create(...)` call.